`onNotificationServiceStatus` is the Windows-only method of the Zoom Meeting SDK's IAuthServiceEvent interface, and it reports the status of the notification service. It takes an `SDKNotificationServiceStatus` and an `SDKNotificationServiceError`. Although it appears in an `#if defined(WIN32)` block, the Zoom plugin's implementation guide says it must be implemented on Windows:

```cpp
#if defined(WIN32)
    void onNotificationServiceStatus(SDKNotificationServiceStatus status, SDKNotificationServiceError error) override;
#endif
```